Printing Claude's answer as it is generated takes only a `with` block and a loop in the Claude Python SDK. Given an SDK `client`, a `model` name and a `messages` list, the following code writes out each piece of text as it arrives:

```python
with client.messages.stream(
    model=model,
    max_tokens=1000,
    messages=messages
) as stream:
    for text in stream.text_stream:
        print(text, end="")
```

The `with` statement opens the SDK's simplified streaming interface, `client.messages.stream()`, and the text comes from `stream.text_stream`.